A physician trying an agent on a sandbox panel of patients has two questions: whether she must log in again for each patient, and whether the agent can alter charts by default. For mcp-server-fhir, the experimental FHIR connector in the anthropics/healthcare repository, the answer to both is no. A scope is the set of permissions requested at login, and the server's default SMART scope is `user/*.rs`. Its README sums that up as "one login, whole panel, read+search only". Writing requires passing `connect()` a write scope such as `user/*.cruds`.

Her sandbox might not support the newer way of writing scopes. mcp-server-fhir accounts for this by negotiating scope syntax from v2 down to v1 against servers that don't advertise `permission-v2`.